Dara keeps losing her reading glasses and wants a small wall holder shaped for the narrow spot beside her door. She has a 3D printer but has never learned modeling software, so she has been printing other people's designs that don't fit.

Claude 3D Builds suits this job. It is a type of artifact for designing physical objects with Claude, offered in beta on Pro, Max, and Ultra plans. Dara describes the holder in words, and Claude creates a 3D model from her description. That model isn't fixed. She can change it, test how it might behave, and export it for 3D printing. To begin, she opens a chat, asks Claude to use 3D Builds, and says what she wants to make.